The HubSpot integration for Claude, available in the Claude marketplace, includes four social media tools in its tool list:

- `get_social_channels`
- `read_social_posts`
- `manage_social_posts`
- `get_social_post_analytics`

One name refers to social channels, two refer to social posts, and one refers to social post analytics. They are part of an integration that brings HubSpot customer context into Claude.